Zipping the project, uploading it and then applying the agent's edits by hand is the routine for a developer of a hiking-trail conditions app. The history is lost on the way in, and the commits have to be recreated on the way out.

Claude Managed Agents replaces this with a `github_repository` entry in the session's `resources`. The repository is cloned into the session container during initialization, before the agent starts executing, so the code is in place from the first turn. The agent can read, edit, commit and push by running `git` through `bash`. The entry requires `type`, `url` and `authorization_token`, a GitHub Personal Access Token with repository access. With a fine-grained token, pushing needs `Contents: Read and write`.

Repositories are cached, so later sessions that use the same repository start faster.